# Prompt review: four requests to Claude for Android, improved

Claude for Android can draft messages, create calendar events, and set alarms and timers through the phone's apps, on all Claude plans. It gives the best results when a request names the type of action and supplies details such as recipients, dates, times, and durations.

**"Wake me at 7."**
The time is ambiguous. An alarm request should state AM or PM and any recurring days. Better: "Set an alarm for 7 AM tomorrow." Claude creates the alarm directly with the device's standard alarm function and accesses no personal data to do so.

**"Start a timer."**
Both the duration and the purpose are missing. Saying what a timer is for helps with labeling. Better: "Start a 20-minute timer for my workout."

**"Answer my supervisor's last email."**
Claude does not read existing emails or messages, so it can't see the one in question. It only creates new content, which goes through Android's sharing system and needs no permissions. Better: "Draft an email to my supervisor about the project update," followed by the points to include.

**"Set up lunch."**
The action, day, and time are all unstated. Better: "Schedule a team lunch for next Thursday at noon." Claude can write or draft an event using just the system UI without any permission. Checking for a free slot first is different, because reading the calendar and viewing events requires permission. Claude accesses only the data that a request needs, here the event details used to check availability and create or modify events.

In every case, review the content in the destination app before sending or saving it.